A 2024-vintage AI usage policy may be silent on the state AI laws, the EU AI Act implementing acts, the 2025 COPPA amendments and the team's real use of Copilot and Claude for Work. Many firms and in-house teams are in that position or have no written policy at all, according to the stated purpose of policy-starter. That skill, in the ai-governance-legal plugin of Anthropic's claude-for-legal repository, answers the gap with a draft for review.